Coaches using a fitness app can shelve a training-plan project at any time. After shelving, the history view shows the batch and its last stage as "in progress" indefinitely, because the view is fed only by live events.

Shelving archives a session in Claude Managed Agents (beta), and the batch is a dynamic workflow run that proceeds in phases. An archive that the server accepts ends each run still open with `result.type: "stopped"`. After the archive, the run's `workflow_run.status_ended` doesn't arrive on the event stream, and neither does the `phase_ended` of a phase still open.

To read them, list the session's events after the archive, and close the batch and stage rows from that list.

This applies to archives only. After an accepted delete, no `workflow_run` event reports the end of the session's runs. The server might also refuse the archive with a 400 while a run is open.